At 7 a.m. Jamal finds that his overnight batch with Claude Code stalled hours earlier, waiting for a yes that no one was awake to give.

For runs like this, Claude Code offers the Don't ask permission mode. A permission mode sets what Claude may run without stopping for approval, and Don't ask is the right one whenever no human is around to approve prompts: CI pipelines, scheduled jobs and overnight batches. Claude still does what needs no approval in Manual mode, such as file reads inside the working directories, and it uses the tools that Jamal pre-approved. Anything that would otherwise prompt gets auto-denied. The denial is the point of the mode, because the pipeline keeps moving instead of hanging on an approval.